A veteran geography teacher has little patience for technical messages. When software fails and reports something about a script or a file, he cannot tell what it means for tomorrow's class.

The `k12-lesson-plan-creation` skill in Anthropic's anthropics/k12-teacher-skills repository sets a rule for how Claude speaks to him: teacher language only. Claude is told to name what the teacher is getting and never to use tool names, file names, "JSON", "rendering" or "artboards". When it is making Word files, it says "Word document". Otherwise it says "your documents" or "pages". Errors follow the same rule. If something goes wrong while his lesson plan, student materials and observation template are being produced, the skill has Claude say that the documents couldn't be made, not that a script failed.